# Review: trimming a PDF extraction section in an Agent Skill

An Agent Skill gives Claude instructions through a `SKILL.md` file. This review covers a section of one such file that explains how to extract text from a PDF in Python.

**Submitted text (approximately 150 tokens):**

```markdown
## Extract PDF text

PDF (Portable Document Format) files are a common file format that contains
text, images, and other content. To extract text from a PDF, you'll need to
use a library. There are many libraries available for PDF processing, but
pdfplumber is recommended because it's easy to use and handles most cases well.
First, you'll need to install it using pip. Then you can use the code below...
```

**Reviewer comments:** The starting assumption for Skill authoring is that Claude is already very smart, so a Skill should supply only context that Claude lacks. I put three questions to this paragraph. Does Claude really need this explanation? Can I assume Claude has this information? Does this paragraph justify its token cost? The definition of PDF, the remark that a library is needed, and the pip reminder all fail.

It is true that `SKILL.md` is loaded on demand, but once it is loaded, every one of these tokens competes with conversation history and other context.

**Requested replacement (approximately 50 tokens):**

````markdown
## Extract PDF text

Use pdfplumber for text extraction:

```python
import pdfplumber

with pdfplumber.open("file.pdf") as pdf:
    text = pdf.pages[0].extract_text()
```
````

The shorter version names the library, shows the call, and assumes Claude already has information about PDFs and how libraries work. It uses about a third of the tokens.